**Downgrading Claude with a reset still unused**

Downgrading or canceling a Claude plan removes any offer to restore usage that hasn't been redeemed yet. A user who plans to move to a lower plan and still wants the benefit has to apply the offer first, which is possible because there is no need to hit a limit beforehand. The offer lost this way is the limit reset that Anthropic occasionally provides to eligible plans.